**Finding out which models you really have**

Kwame teaches a coding bootcamp and keeps a handout listing the Claude models that students can pick in Claude Code. A student says that her list looks different, and Kwame can't tell whether the handout or the student is mistaken.

A written list goes stale, because exact model names, versions, and availability change over time. The reliable answer for any account comes from a command inside Claude Code:

```
/model
```

It can be run at any time and does three jobs: it shows the model currently in use, it lists the models available to that account, and it lets the user switch between them. Since `/model` is always the source of truth for the account it runs on, Kwame can replace his list with a single instruction to run it.